**Which `HttpResponse` do I import for `files().download`?**

*My IDE offers several classes with that name. I'm calling the download method in the Anthropic Java SDK and don't know which one matches, or why I'm not getting a typed model object like I do for messages.*

Import the SDK's own class, `com.anthropic.core.http.HttpResponse`. Some API responses aren't necessarily parsed as JSON, and for those the SDK defines methods that return a binary response of this type. Downloading a file is one such method:

```java
import com.anthropic.core.http.HttpResponse;

HttpResponse response = client.files().download("file_abc123");
```

The string argument identifies the file. The content is available through `response.body()`, which you can copy to a file with `Files.copy` or send to an `OutputStream` with `transferTo`. Open the response in try-with-resources when you read the body.